An admin building an iOS/iPadOS app-protection policy in the Microsoft Intune admin center can't search for Claude for Intune, Anthropic's managed iOS app for Enterprise organizations. The reason is that Microsoft doesn't list it among protected apps yet. The workaround is manual entry: choose "+ Select custom apps" and enter the app's bundle ID. Make sure the entry moves into Selected Apps, and back on the Apps tab check that it is listed under Custom apps. The value to enter is `com.anthropic.claudeforintune`.